Customer support chat is a Claude use case in which one chatbot can serve customers in many languages. It draws on multilingual support, Claude's ability to read and write across languages, which every Claude model has. Claude infers the response language from the conversation, but a production chatbot should state the target language explicitly. When customers pick a language at runtime, the application should interpolate that choice into the system prompt instead of relying on inference. The Claude Platform guide for building such a chatbot is called "Customer support agent."